**Running Claude Code with just the MCP servers you pass in**

MCP servers can be configured for Claude Code in several places, including a plugin, `~/.claude.json`, and `.mcp.json`. To ignore those for a session and work from a list you provide on the command line, put the list in `--mcp-config` and add `--strict-mcp-config`, for example `claude --strict-mcp-config --mcp-config ./mcp.json`. The result isn't always limited to your list. Unless artifacts are off for that session, the built-in server that Claude publishes artifacts through, named `claude-artifacts`, can load as well.